An online chess school shows Claude's commentary on a student's game as it is written. The server currently repackages every chunk into a JSON envelope that the team invented, and the page has matching code to unpack it.

The Claude TypeScript SDK can relay a stream itself, so the custom wire format can be deleted. The server handler turns the stream into a readable stream and returns it as the response body:

```typescript
const stream = client.messages.stream({
  model: "claude-opus-5-6",
  max_tokens: 64000,
  messages: [{ role: "user", content: "Comment on this game" }],
});

return new Response(stream.toReadableStream());
```

On the page, `MessageStream.fromReadableStream(res.body!)` from `@anthropic-ai/sdk/lib/MessageStream` reads it back.

This relay does no filtering. Every event goes to the browser, thinking and tool calls included. If the school wants students to see only the commentary and not the reasoning or tool calls behind it, the server should send only the text.